The same agent settings can score differently on repeat runs, as cached Haiku showed by passing 7 of 10 insurance claims once and 4 of 10 the next time. Such swings became visible because each configuration with prompt caching was run twice, with passes, number of requests, per-task cost, cost per 10,000 tasks and missed cases logged per trial. This comparison across model, effort and caching appears in the Claude Cookbook guide "Cost Optimization on the Claude API," published August 9, 2026.